Inspecting a Checkly test session from an agent can involve the session, its results and the result assets. The tool `get-test-session` is named for the session, while `list-test-session-results` and `get-test-session-result` are named for results. Assets have their own pair, `list-test-session-result-assets` and `fetch-test-session-result-asset`. These five test session tools belong to the server that the Claude marketplace lists as the "Checkly" plugin: Checkly's official MCP (Model Context Protocol) server, known as Checkly MCP.